**Q: Any working samples shipped with plugin-settings?**

Three, all in the `examples/` directory of the plugin-settings skill, which belongs to the plugin-dev toolkit in anthropics/claude-plugins-official. The skill documents how a Claude Code plugin stores its configuration in a `.claude/plugin-name.local.md` file, and each example covers a different piece of that pattern:

- `read-settings-hook.sh` is a hook that reads and uses settings.
- `create-settings-command.md` is a command that creates a settings file.
- `example-settings.md` is a template settings file.

If your task is consuming configuration from a bash hook, start with `read-settings-hook.sh`, which the skill points to as its complete working example of checking for the file and parsing its frontmatter.